**Q: Lab safety in the clinical-trial-protocol skill: shift tables plus per-parameter cutoffs, with the listed cutoffs being examples. Correct?**

Correct. The clinical-trial-protocol skill in Anthropic's anthropics/healthcare repository calls for shift tables that move from each participant's baseline CTCAE severity grade to the worst post-baseline grade. They cover hemoglobin, ANC (absolute neutrophil count), platelets, creatinine, ALT, AST and bilirubin.

The protocol must also define thresholds for Potentially Clinically Significant (PCS) values for each parameter and report their frequency by treatment group. The skill's example thresholds are hemoglobin <8 g/dL, ANC <1.0 × 10^9/L and ALT >3× ULN, the upper limit of normal.